**Q: I assumed the capacity-plan skill in Anthropic's Operations plugin was only for quarterly planning season. Am I right, or are there other times I'd reach for it?**

Quarterly planning is only one of four situations it is meant for. The skill, part of the Operations plugin in Anthropic's knowledge-work-plugins repository, is also intended for moments when a team feels overallocated and you need numbers to show it. A third use is the decision between hiring more people and deprioritizing some work. The fourth is stress-testing: checking whether upcoming projects fit the people you already have. If a new project is about to land on a team that already feels stretched, running `/capacity-plan` fits the skill's purpose just as well as running it before a quarter starts.